**Sending a linked profile to someone who can't approve for it**

Take a user profile that is connected to a customer's Claude organization, and an approver who isn't able to approve for that organization. The attempt can fail in two ways under Claude Platform OAuth linked billing, currently in beta. In one, the approval page offers no organization, the person heads back to the app, and the redirect carries `access_denied`. In the other, the error returned is `user_profile_already_linked`.